# Paused or unpaused: two response shapes compared

Whether a compacted response contains an answer depends on one boolean. In the Claude Messages API, threshold compaction (beta, `compact-2026-01-12`) summarizes the conversation when input tokens hit a trigger, and `pause_after_compaction` (default `false`) controls what happens next.

| | Default | `pause_after_compaction: True` |
| --- | --- | --- |
| First block | `compaction` | `compaction` |
| Following blocks | Regular blocks such as `text` | None |
| Suits | Ordinary conversation | Adding content, or counting compactions for a token budget |

**Unpaused.** The content begins with `{"type": "compaction", "content": "Summary of the conversation: ..."}` and the reply follows. The block must travel back on subsequent requests for the shortened prompt to apply. In Python:

```python
messages.append({"role": "assistant", "content": response.content})
messages.append({"role": "user", "content": "Now add error handling"})
response = client.beta.messages.create(
    betas=["compact-2026-01-12"],
    model="claude-opus-5-6",
    max_tokens=16000,
    messages=messages,
    context_management={"edits": [{"type": "compact_20260112"}]},
)
```

**Paused.** A client tracking a token budget sets the trigger and the pause together, in a single edit:

```python
context_management={"edits": [{
    "type": "compact_20260112",
    "trigger": {"type": "input_tokens", "value": TRIGGER_THRESHOLD},
    "pause_after_compaction": True,
}]}
```

Here `TRIGGER_THRESHOLD` is the client's chosen trigger, at least 50,000 tokens. Whenever `response.stop_reason == "compaction"`, the client adds one to its `n_compactions` counter and appends `response.content` as an assistant message before continuing.

**A block can be empty.** If no summary gets written, `content` is `null` (`None` in Python), the API ignores the block, and the conversation remains uncompacted, so the original messages have to stay. A pausing request still pauses in that situation. When safeguards block the summary, the stop reason is `refusal` rather than `compaction`; checking for the block catches that pause too.